**Moving from a MacBook to a Windows machine. Do my Anthropic profiles still go in `~/.config/anthropic`?**

That path is the default for Linux and macOS. On Windows, the Claude SDK uses `%APPDATA%\Anthropic` as the configuration directory, the folder written as `<config_dir>` that holds your profiles (named configuration files for the SDK and the `ant` CLI). Non-secret settings sit under `configs` in that folder, and secret cached tokens sit under `credentials`.

One variable outranks both defaults. When `ANTHROPIC_CONFIG_DIR` is set, the SDK takes its value as the configuration directory, so check for it on the new machine before deciding where to put the files.